A newsroom's headline tool gets Claude's output incrementally in two places, written by two different people, and a shared function must tell which kind of object it was handed. Version 1.x of the `anthropic` Python SDK keeps the two kinds apart according to how the stream was created.

Calling `create(stream=True)` gives a raw stream, whose type is `anthropic.Stream`, or `AsyncStream` in async code. Objects from the `client.messages.stream()` helper are `anthropic.lib.streaming.MessageStream`, or `AsyncMessageStream` in async code.

```python
import anthropic
from anthropic.lib.streaming import MessageStream

def origin(x):
    if isinstance(x, MessageStream):
        return "messages.stream() helper"
    if isinstance(x, anthropic.Stream):
        return "create(stream=True)"
```

Each `isinstance` check has to name the type matching the call that produced the value. Testing a helper object against `anthropic.Stream` returns `False` in 1.x, so keep `Stream` only where the value really is a raw stream.